Marcus plans events and often starts drafting a conference schedule with an AI assistant on his office desktop, then wants to carry on from his laptop at the venue that evening. When he opens a new session there, the thread of the work is gone.

The Claude marketplace listing for Vertiso Memory, a portable memory layer for AI agents, points to session tools for this. It says that tools like hello, handoff and wrap-up let work continue cleanly across sessions and devices. For Marcus, both parts of that claim matter, since he changes session and machine at once. In the listing's tool list, `hello` and `handoff` appear by those names, alongside `handoff_resume` and `goodbye`. Wrap-up is mentioned in the description but is not among the listed tool names.